**Task budget versus `max_tokens` for Claude API agents**

*Will a task budget hard-stop my agent once it's used up, or do I still need `max_tokens`?*

Don't rely on a task budget as a hard stop. On the Claude API, a task budget informs Claude of the number of tokens available to an agent loop, which paces the task as a whole. It works as a target and doesn't cap usage. `max_tokens` is the enforced limit: it bounds thinking and text together, but for a single request, and each request in a tool loop has its own. Use a task budget for pacing across the job, and set `max_tokens` when you need a firm ceiling on each call, keeping it high enough that answers aren't cut off.